**Go, Java, CLI: syntax for "no repositories" on a Claude Tag Bundle?**

*Three tools, one cleanup task.*

In Update Bundle Repositories, pass the empty list that your client uses:

| Client | Write access list | Read-only list |
| --- | --- | --- |
| Default form | `[]` | `[]` |
| Go | `[]string{}` | `[]string{}` |
| Java | `List.of()` | `List.of()` |
| CLI | `--repository '[]'` | `--read-only-repository '[]'` |

An emptied list is not a full revocation. Claude can keep access through another Bundle that grants write access, through content that a running session already copied, through access that the lists never show, or through read-only access that a person also granted in claude.ai. The Claude Tag API is a beta limited to Claude Enterprise organizations.